**Brightflag in the Claude plugin marketplace**

Brightflag is a legal software platform with a listing in the Claude plugin marketplace, at claude.com/marketplace/plugins/brightflag. In that listing Brightflag calls itself "the intuitive, AI-powered Enterprise Legal Management platform that empowers corporate legal teams and outside counsel to unlock business growth." The description is Brightflag's own, and it names two audiences: the legal teams inside companies and the outside counsel who work with them.

The plugin links Claude to Brightflag. Once connected, a user can interact with three kinds of Brightflag data within Claude: matter data, vendor data and spend data. The plugin does this through named tools, and two groups of them concern legal matters and invoices.

Three tools carry "matter" in their names and deal with finding or classifying matters. They are `search_matters`, `search_matter_attributes` and `list_matter_categories`. Two of the three begin with `search_`, and the third begins with `list_`.

Four tools concern invoices. One, `search_invoices`, follows the same `search_` naming pattern as the matter searches. The other three begin with `get_`: `get_invoice`, `get_invoice_review` and `get_invoice_workflow`. Their names separate the invoice itself from its review and from its workflow.

Taken together, these seven matter and invoice tools are part of a set of eighteen that the Brightflag plugin provides to Claude.